**Checking what a trip really costs before paying**

A low fare can still lead to an expensive journey, and one hotel room can carry different prices in different places. Those two observations are the stated basis of a Claude marketplace plugin that checks flights, hotels and real trip costs ahead of payment and then makes the booking for the traveller. The plugin is LetsFG, whose listing headline reads "Book the best flights or hotels".